**Q: I run a small shop and use Anthropic's Small Business plugin. When I ask it to write a job ad, is it working from some template or just improvising?**

It works from a written guide. The plugin, published in the GitHub repository anthropics/knowledge-work-plugins, contains a skill called job-post-builder, and that skill includes a reference file titled the Job Post Structure Guide, at `small-business/skills/job-post-builder/reference/job-post-structure.md`. The guide tells Claude to use its structure for every job post. It also states the aim of that structure: a posting that attracts strong, self-aware candidates, "not one that checks an HR box." The guide covers both the sections a post should have and writing principles such as length, tone and inclusive language.